Flagged content and legal holds are excluded from legacy zero data retention (Legacy ZDR) on the Claude API. They come under retention that applies regardless of which data handling arrangement an organization has. Legacy ZDR itself is defined with a carve-out: Anthropic does not store prompts or responses at rest after the API response is returned, except where needed to comply with law or combat misuse. HIPAA readiness lists the same two items as not covered.